**Closing sequence of the legal-clinic cold-start interview**

In the legal-clinic plugin of Anthropic's claude-for-legal repository, the cold-start-interview skill records a law school clinic's setup in a practice profile. After writing the profile, Claude is told to go through these steps with the supervising professor, in this order.

1. **Confirm the supervision style.** Claude shows which style was picked (formal queue, flags or lighter-touch), explains what it means in practice, and asks, "Right call?"
2. **Show the practice-area templates table.** These are the documents that the `/draft` skill will know how to start. Claude asks whether anything is missing.
3. **Offer a `/ramp` preview.** `/ramp` is the student onboarding skill, and Claude offers to walk the professor through it as if the professor were a new student.
4. **Note what was not provided.** With no clinic handbook, `/ramp` covers the commands but not the clinic's specific procedures. With no local court rules, `/draft` formats documents using state defaults.
5. **Address a LIMITED DATA flag, if there is one.** The flag is set when fewer than 10 materials were shared during the interview. Claude says that downstream skills will be generic until more materials are added, then names the specific biggest gap and the biggest easy win. The skill's example of an easy win is uploading two or three recently filed motions so that `/draft` gets sharper on the clinic's formatting conventions.
6. **Advise connecting a research tool** before the first case review or memo. Without one, every citation is flagged as unverified; with one, citations are verified against a current database. In Cowork the path is Settings → Connectors, and in Claude Code the user authorizes the tool when a skill prompts for it.
7. **Close** with a note that any answer can be changed later.